**Complaints about everyday work being refused**

Fatima administers developer tools at a logistics company. Several engineers report that Claude Code refuses routine steps involving the company's own repositories and storage, and she has been guessing at the rules from screenshots of their errors.

The engineers use auto mode, a permission mode in which a classifier model reviews Claude's actions instead of asking a person. Fatima can read the built-in rules directly by running this command:

```bash
claude auto-mode defaults
```

It prints the rule lists built into Claude Code as JSON, so she can compare the refused steps with the actual defaults.

When routine actions are the ones being blocked, an administrator can add trusted repos, buckets, and services through the `autoMode.environment` setting. Fatima lists the company's repositories and buckets there. For the trusted domains, buckets, and services she lists, the allowance covers sending data, not destructive or credential operations.